# Design note: a local mirror of a Claude API memory store

**Goal.** Keep a local copy of the documents in a memory store, using the Claude API's beta memory endpoints, and download text only when needed.

**Data model.** Each remote item is a `BetaManagedAgentsMemory` object, which stands for a text document at a path inside the store. The mirror keeps one row per memory with its `id`, `path`, `content_sha256`, and text.

**Primary key.** Rows are keyed on `id`, not on `path`. A memory keeps its ID when its path changes, so a moved document updates an existing row instead of looking like one deletion plus one addition. The ID is also what the API expects for retrieving, updating, or deleting a memory.

**Controlling payloads.** The optional `view` query parameter (type `BetaManagedAgentsMemoryView`) governs whether a returned `memory` or `memory_version` includes `content`. `full` includes it and `basic` does not.

**Initial load.** The first run needs all of the text, so it lists with `view=full`. In that mode a page holds no more than 20 items, so a store with 100 memories takes at least five pages.

**Routine sync.** Later runs list with `basic`. The hash and size are always set, so the job compares `content_sha256` against the stored value and fetches only the memories that differ or are new, one at a time:

```
GET /v1/memory_stores/{memory_store_id}/memories/{memory_id}
```

**Rejected alternative.** Listing with `full` on every run would transfer unchanged text again and keep the job under the 20-item page limit each time.